**Q: We treat infrastructure as code. How much of a Claude Enterprise plugin marketplace's life cycle has to stay manual?**

Three steps happen in claude.ai and have no Plugins API equivalent: creating a marketplace, connecting it to a repository, and deleting it.

Around those steps, code can do the checking and the lookups. Before connecting, test the content with `POST /v1/organizations/plugin_marketplaces/validate_repository` or `POST /v1/organizations/plugin_marketplaces/validate_archive`. Once the marketplace exists, `GET /v1/organizations/plugin_marketplaces` lets you find its ID, and `GET /v1/organizations/plugin_marketplaces/{marketplace_id}` looks up that one marketplace. A workable flow is to validate in your pipeline, have someone connect the repository in claude.ai, then fetch the ID. All of these calls require an Enterprise Admin API key.